**Q: If I understand Claude Enterprise correctly, which models a team is allowed to use and which model their chats open with are two separate settings. Have I got that right?**

Yes. Model controls in Claude Enterprise work at two levels. Entitlements determine which models a team can access. Defaults set which model a new conversation starts on. Anthropic's August 2026 cost guide gives an example of combining them: an admin can entitle the teams doing the organization's hardest work to the most capable models and default everyone else to Sonnet, which the guide describes as the model for everyday work and analysis. In Anthropic's suggested order of cost controls, model controls come after access gating and before hard spend caps.